`stop_reason` is a field on every Claude API Messages response, and it reports why the model stopped generating. It takes one of seven values: `end_turn`, `max_tokens`, `stop_sequence`, `tool_use`, `pause_turn`, `refusal` and `schema_enforcement_failed`. In the TypeScript SDK (`@anthropic-ai/sdk`), the value is read directly from the object that `client.messages.create` returns.

```typescript
const response = await client.messages.create({
  model: "claude-opus-5-6",
  max_tokens: 16000,
  messages: [{ role: "user", content: "What is the capital of France?" }],
});
console.log(response.stop_reason);
```